`templates/generator_template.js` is a reference file in the algorithmic-art skill from Anthropic's anthropics/skills GitHub repository. It covers p5.js best practices and code structure principles, showing how to organize parameters, use seeded randomness and structure classes. The skill states that it is "NOT a pattern menu": Claude applies its principles to build unique algorithms. Those algorithms are embedded inline in the HTML artifact, and Claude is told not to create separate .js files for them.